**Q: Quickest way to tell whether Claude Code is on my subscription or an API key?**

Run this command inside Claude Code:

```
/status
```

It displays the authentication method that is active at that moment, so you can see whether a key from the `ANTHROPIC_API_KEY` environment variable is in use. Checking it periodically is a recommended practice. Claude Code gives an environment variable key priority over a logged-in subscription and bills that usage at API pay-as-you-go rates, so a key left in a shell configuration file can take over even though you are signed in to your subscription.